The co-owner of a yoga studio is about to send a profitability figure to her business partner. She would like a quick way to tell whether the number is broken before it leaves her hands.

The QuickBooks report traps file in Anthropic's Small Business plugin gives skills a sanity check to run before publishing any margin figure. Two signs matter: a gross margin of exactly 100%, or a business showing zero expenses against real revenue. Either one means the P&L summary trap fired.

That trap is the top-level summary of the QuickBooks profit-and-loss response contradicting its own rows, with values such as `totalExpenses: 0` and `grossProfitMargin: 100`. When a sign appears, the file says to recompute the figure from the rows rather than report it.